`settingSources`, an option of `query()` in the TypeScript Agent SDK, loads only the settings sources you list out of `"user"`, `"project"` and `"local"`. With `["project"]`, the SDK loads `.claude/settings.json` and ignores user and local settings. The `"project"` entry has a second role: include it to load CLAUDE.md project instructions.

```typescript
import { query } from "@anthropic-ai/claude-agent-sdk";

const result = query({
  prompt: "Run CI checks",
  options: {
    settingSources: ["project"] // Only .claude/settings.json
  }
});
```